`handle_item()` (TypeScript: `handleItem()`; Go: `HandleItem()`) is the single-item entry point of `EnvironmentWorker`, the SDK worker for self-hosted Claude Managed Agents environments (beta). It serves a work item that a poller claimed earlier, and it returns when the worker finishes with that item's session. The poller may be the CLI command `ant beta:worker poll --on-work` or code you wrote. Its counterpart, `run()` (Go: `Run()`), runs indefinitely and picks up each session as it arrives.